Three weeks after a naming brainstorm, a product manager at a bicycle maker realizes she deleted the claude.ai chat that held the shortlist. She asks the internal tools developer, who has organization-wide access to the company's Claude Enterprise data, to bring it back.

The developer's access is the Compliance API, which retrieves chats, files, projects, and session transcripts, and it has no way to restore this chat. Four kinds of content are unrecoverable through it:

- chat content that users deleted in claude.ai
- content deleted through the Compliance API itself
- content removed by the organization's retention policy
- deleted remote sessions (sessions that ran in the cloud)

The workable design is to export anything worth keeping before it is deleted. A job can copy message bodies and file contents from the chat, message, and file endpoints, using a Compliance Access Key that carries `read:compliance_user_data`.